Every result from a background tool should say which piece of work it belongs to, whether it reports success or an error. A build tool in an async tool loop on the Claude Messages API might, for example, start each output with the name of the build target. Anthropic's tutorial models this by putting the package's name at the start of the output of its slow stand-in tool. Developers keep the pattern when they substitute their own tools for `run_tests` and `list_packages`.